**Documents and initiatives in the Linear GraphQL API**

`documents(filter, first)` and `document(id)` read Linear's project and team docs, whose `content` is Markdown. `documentCreate` adds one from a `title`, `content` and either a `projectId` or an `issueId`. Initiatives are Linear's cross-project groupings and are read with `initiatives(filter)` or `initiative(id)`. The linear-api skill reference in Anthropic's claude-tag-plugins repository lists these operations together.

```graphql
documentCreate(input: {title, content, projectId | issueId})
```